A Windows user without any existing data in Claude Desktop on third-party (3P) needs an application-data directory, and from version 7.37095.0 onward the app launches a separate program to create it. This applies on Windows Server 2022 and on Windows 10 version 21H2 or later, but not to the Microsoft Store package. The program is published by `Anthropic, PBC`, sits in the `resources` folder of the installed app, and is named `claude-make-data-folder.exe`.